Nomura Research Institute (NRI) evaluates multiple AI models when it builds AI solutions for clients, looking for the best fit for each specific task. It does not rely on standard industry benchmarks. NRI instead develops custom tests based on real Japanese business operations to see how models perform in practical settings. According to Anthropic's case study, this process led NRI to select Claude in Amazon Bedrock for its specialized terminology review system for Japanese business documentation.